**Q: I keep seeing HubSpot mentioned as a Claude Cowork customer. Who are they, and how widely do they actually use it?**

HubSpot is a large North American software company described as an agentic customer platform, one that helps marketing, sales, and customer service teams drive growth. In a customer Q&A published on claude.com, nine HubSpot product and marketing leaders walked through how their teams use Claude Cowork in practice as the company scales it across teams. That Q&A gave two headline results. Hundreds of marketers were using Cowork across HubSpot's marketing organization, and internal builds that used to take multiple weeks had been compressed to three hours.